# Annotated Python: a recorded strip of Claude's thinking blocks

A *strip* deletes `thinking` and `redacted_thinking` blocks from a Claude conversation. With preserved thinking, the API can refuse a replayed block with a 400 when the conversation before it was edited, and a strip is one way to recover. The helper below changes the stored history, so every later request is built from the stripped copy.

```python
THINKING = ("thinking", "redacted_thinking")

def strip_and_record(conversation, save):
    for message in conversation["messages"]:
        if isinstance(message["content"], list):
            message["content"] = [
                block for block in message["content"]
                if block["type"] not in THINKING
            ]
    save(conversation)
```

**Why `save` matters.** A strip must be deterministic and recorded. A harness that filters only the retried request reloads the refused blocks on the following turn, sends them again and fails again, on every turn until the conversation ends.

**Caller one: required deletion.** When `system` or `tools` holds a secret, injected text or personal data that must be deleted, the harness stops sending it in running conversations as well as new ones. It removes the content and deletes all thinking blocks in those conversations, accepting the loss of the preserved thinking. Setting `prefix_mismatch_behavior` to `"drop_block"` is not enough here, since it leaves the blocks in stored history.

**Caller two: several models, no adaptive thinking.** If each model in a conversation has its own `system` or `tools`, each keeps its last version, yet requests still fail where one model runs the prefix check on another model's blocks. Sending `"drop_block"` on that model's requests solves it, but that value needs `adaptive` thinking. Without it, the harness moves to one shared `system` and `tools` and calls the helper once to delete all earlier thinking.